**I assumed letting a third party use our key means an asymmetric key pair. Is that what Claude wants from AWS KMS? I also can't find the regionality setting.**

Claude's customer-managed encryption keys (CMEK) use a symmetric key. On the **Configure key** step of the AWS KMS Create key wizard, make sure these options are selected:

* **Key type:** Symmetric
* **Key usage:** Encrypt and decrypt
* **Key material origin:** KMS
* **Regionality:** Single-Region key

The last two sit under **Advanced options**, which is where your missing setting is. You choose the region itself before starting the wizard, by switching the AWS KMS console to it. The key can live in any AWS commercial region, and `us-east-2` gives the lowest latency.